**Turning off dynamic workflows for everyone**

When a Claude Enterprise organization wants nobody to run Claude Code dynamic workflows, the long sessions that handle jobs like migrations and audits end to end, two organization-wide routes exist. The first is for owners: open Organization settings > Claude Code and switch the Workflows toggle off. The second goes through `managed-settings.json`, where the managed settings receive the following line:

```json
"disableWorkflows": true
```

Restricting only one group is done differently, by leaving the capability off in that group's custom role.